"Let's switch it on and roll back if it breaks," a developer proposes. The product is an event-planning agent on a self-hosted Claude Managed Agents server, and the goal is to push operator notices, such as a venue change, into sessions that are already running.

Those notices are `system.message` events. The field `system_message_supported`, in a model's `models.settings` entry in the settings file, says whether sessions on that model accept them. Trial and rollback does not work for this field. If the inference provider refuses a message with the `system` role, every later turn of a session that received the event fails, even after the field is set back to `false`.

The developer first confirms that the provider accepts a `system`-role message on that exact model, and only then sets the field:

```yaml
models:
  settings:
    <model-id>:
      system_message_supported: true
```